# True or false: six claims about the browser use tool

These statements concern `browser_toolset_20260801`, the Claude API toolset that lets Claude operate a browser run by your application. Your executor performs the calls and reports tabs in a `browser_state` block, which the API turns into text for Claude.

**1. The API generates `tab_id` values.**
False. Your application assigns them. A counter or your automation library's page identifier works, provided that the string is stable and isn't reused while an earlier result still lists a tab with that identifier as open.

**2. `"state_changes": []` is the way to report no side effects.**
False. An empty array is rejected, so leave the field out. When present, it holds download events and one `tab_opened` entry per tab that the call opened and left open, with that `tab_id` also in `tabs`.

**3. A `switch_tab` call whose `tab_id` contains a newline should get an error result.**
True. The API renders that input into the result text, so for `switch_tab` and `close_tab` it must be non-empty, at most 4,096 characters, and free of control characters and Unicode line or paragraph separators. A violating call gets no `browser_state` block.

**4. Escaping by the API makes a download's `path` trustworthy.**
False. The API quotes and escapes a download entry's `url`, `path`, and `error` as it does titles, but Claude still reads them and they remain untrusted.

**5. An empty `read_network` result proves that the tab made no requests.**
False. The optional `read_network` and `read_console` members have entries only from the time your automation attached to the tab.

**6. `list_tabs` can succeed with no tabs open.**
True. Claude then receives `No tabs available`. Otherwise it receives `Available tabs:` and one line per tab, indented two spaces, such as `• tab_id tab-1: "Documentation" (https://example.com/docs) (current)`, where `(current)` marks only the active tab.